Halve the page size and go again: that is the home-made rule in a wind-farm maintenance company's transcript tool whenever a long session from an engineer's laptop is refused. The rule is unreliable, and the developer wants a dependable one.

The refusal is a Claude Compliance API 400 with `transcript_page_read_limit_exceeded` in `error.details.error_code`, returned by `GET /v1/compliance/apps/sessions/local/{session_id}/messages` for a very large local session (a session on a user's machine). Lowering `limit` does not reliably avoid it, and the failed request should not be retried, whichever sort order it used.

What to do next depends on the direction. If the request had `order=desc`, abandon the newest-first read and restart that session oldest first, with `order=asc` or no `order`, and without `page`. If the request was already oldest first, stop reading that session and record it as incomplete.